The Claude API is the baseline for code written for Claude Models on Google Cloud (Anthropic managed). Its behavior holds here unless the platform documents a difference, such as the URL and the use of Google credentials. Vertex AI is a separate offering operated by Google, and its feature limits do not apply. Its client, `AnthropicVertex`, is not used either. In C#, the platform's beta client is created like this:

```csharp
using Anthropic.GoogleCloud;

var client = new AnthropicGoogleCloudClient();
```